A builder planning to run Managed Agents on AWS may ask which of the three routes lists classifier refusals, meaning declines by Claude's safety classifiers, for that API. Amazon Bedrock does not, since the Messages API is its only entry, and Amazon Bedrock (bedrock-runtime) is the same. Looking at Microsoft Foundry or Claude Models on Google Cloud changes nothing, as they also name the Messages API alone. The route that has Managed Agents, in beta, is Claude Platform on AWS.